"Schedule changes reach every assistant within 15 seconds." A music festival's product manager wants that line in the crew app, where several agents run at once and share notes on stage times.

The promise can't be kept with Claude Managed Agents (beta) memory stores in self-hosted sandboxes. An edit made in one session reaches another running session only after both have synced: the first uploads it, then the second downloads it. Workers check whether to sync after tool calls rather than on a timer, so the wait has no fixed length. The 15-second default is only the shortest gap between syncs.

The developer can lower the `EnvironmentWorker` interval, for example `memory_sync_interval=5` in Python, which is the minimum. That narrows the window in which a session reads stale memories, and it costs more memory store requests.